A chief of staff has to explain to her leadership team why one AI product might matter to designers and analysts as well as programmers, and she needs a short description from someone who uses it. Hércules Gimenes, Software Engineering Lead on Brex's Product AI team, called Claude Code an "everything tool." Anthropic's October 2025 article on Brex describes Claude Code, its agentic coding solution, as useful in this sense for integrating Brex's domain knowledge with external best practices. The article ties the label to the range of people involved at Brex, from content designers building technical tools to data analysts democratizing access to data.